**Why Claude stopped asking before read-only connector lookups**

An office manager named Beatrix noticed that Claude Desktop no longer asked permission before looking things up through her connectors. She liked that for most of them but wanted the prompt back for one, and she took the question to her administrator.

The behavior changed in Claude Desktop v20.3155.1 (2026-12-24): read-only tools of known connectors began to run without asking in chats and tasks. The administrator has two ways to bring prompts back.

For a single server, its `toolPolicy` can set those tools to `ask`. This suits Beatrix, because the other connectors stay as they are.

For a wider effect, the managed configuration key `mcpPersistentAlwaysAllowEnabled` can be set to `false`. Claude then also asks before it uses read-only tools of known connectors.